A finance director, Amara, is drafting a one-page guideline for how her department should share work with Claude in its channels through Claude Tag. She wants a working example from an organization that already does this.

Teams at Anthropic follow a pattern with three parts. They delegate work to Claude in bounded ways. They keep human judgment for the calls that need it. And they improve the system as Claude learns what works.

Each part has a counterpart in Claude Tag that Amara can write down. Bounded delegation is a message in the channel stating the goal and what Claude owns. Keeping human judgment means listing the decisions Claude must bring back to a person, such as scope, timeline or a real trade-off. Improving the system means telling Claude in the thread when it surfaces something useful or misses something, and saving that pattern.